**One figure, two destinations: Design artboard and Claude Doc**

When step 5b of the `k12-lesson-plan-creation` skill finds a Design type, Claude follows `rendering/claude-artifact.md` from Anthropic's anthropics/k12-teacher-skills repository. A lesson then has one Design canvas, and some of its documents may be Claude Docs. The same math figure is handled differently in each.

| | Design artboard | Claude Doc |
|---|---|---|
| What it is | A fixed US-Letter page, 816 × 1056, one per sheet of paper | A document for readers who don't need exact format |
| How a figure goes in | As an `<svg>` element | As an uploaded picture, not pasted SVG |
| Format to save | SVG | PNG |

The Doc needs a PNG because an uploaded SVG drops out of its Word and PDF exports. The canvas is what the teacher edits in place in Claude and exports as a PDF to print. Its artboards run left to right in reading order and are named by document and page number, as in `student_materials-p1` and `student_materials-p2`, with the plain name as the title. Student pages and the observation template always use these fixed pages and never tall or flowing ones.

One drawing can serve both destinations. Claude produces exact figures with a short Python script, written and run each time, and does not build them by hand in HTML. Matplotlib, if the sandbox has it, saves either format:

```python
fig.savefig("figure.svg")
fig.savefig("figure.png")
```

Otherwise Claude writes plain SVG using the standard library. Dimensions are given in inches, with `figsize` or at 96 px per inch in SVG, so that the printed figure is true to size. The instruction is to draw a figure once and reuse it everywhere it appears.